Suppose a developer opens with a loose request, names the real goal two messages later, and mentions a constraint only after seeing the first attempt. A second developer writes all of it in one clear opening message. With Claude Opus 4.8, the first approach tends to be less token efficient than the second, and its performance is sometimes lower as well. The pattern to avoid is ambiguous or underspecified prompting conveyed progressively across multiple user turns.